Setting up a project folder or writing an `AGENTS.md` file are among the jobs a learner may face when beginning an AI project of their own. The AI School by MakeBox plugin, listed in the Claude marketplace, has a component for such jobs. Learners get a project structure in Markdown and prompts from the school that they can copy. The component's name is project-starter.